**Q: If context editing trims old thinking, will Claude's advisor give worse advice?**

Advice quality is unaffected, but cost rises. With the beta advisor tool (`advisor_20260301`), `clear_thinking` with any `keep` value other than `"all"` shifts the transcript quoted to the advisor model each turn, which causes advisor-side cache misses. Set `keep: "all"` to keep that cache stable.

Defaults matter when thinking is on and `clear_thinking` isn't configured. Opus models before Claude Opus 4.5, Sonnet models before Claude Sonnet 4.6, and Haiku models through Claude Haiku 4.5 default to `keep: {type: "thinking_turns", value: 1}`, which triggers the misses. Later Opus and Sonnet models, Claude Haiku 5.5, and Claude Fable and Claude Mythos models keep all turns.

Be more careful with `clear_tool_uses`, which is not fully compatible with advisor tool blocks.